# Decision Guide: Claude Code, npm and PowerShell's Execution Policy on Windows

People who install or run Claude Code through npm on Windows sometimes meet this `SecurityError`:

```text
npm : File C:\Program Files\nodejs\npm.ps1 cannot be loaded because running scripts is disabled on this system.
```

After an npm install, typing `claude` can trigger the same error with `claude.ps1` as the named file. The blocker is PowerShell's execution policy, which is refusing to load the `.ps1` launcher scripts that npm generates for its commands. Three responses are available, and the choice depends on what you are prepared to change.

**You want to keep npm and are willing to adjust the policy.** Permit locally created scripts for your own user account, then retry the command that failed:

```powershell
Set-ExecutionPolicy -ExecutionPolicy RemoteSigned -Scope CurrentUser
```

**You want to keep npm and leave the policy as it is.** Call the `.cmd` launchers. `npm.cmd` stands in for `npm` and `claude.cmd` stands in for `claude`. They do the same job, and the execution policy does not cover them.

**You have no need to install through npm.** Use the PowerShell installer, which installs a binary, not a `.ps1` script:

```powershell
irm https://claude.ai/install.ps1 | iex
```

After installing, verify the result from a newly opened terminal with `claude --version`. Output such as `2.1.211 (Claude Code)` shows that the installation worked.